**Q: I've done tool use before, but not with sub-agents. In the Ship Your First Managed Agent workshop, am I right that an investigator's custom tool call gets answered the same way as any other?**

Yes. The workshop's CLAUDE.md says a sub-agent's custom tool call is answered like any other. In a Claude Managed Agents multiagent session, such as the Part 2 setup with an incident commander and investigators, the sub-agent's call arrives on the session stream. What marks it is that `session_thread_id` is set.

The execution location is also the same for every custom tool in this workshop: they run on the local machine, in the function `handle_tool()`. An investigator's request comes in on the session stream, the tool runs locally, and the call gets an ordinary custom tool answer. The workshop lives in the anthropics/cwc-workshops repository.